**Q: I found SEP-2243 about MCP headers. Can I implement straight from it, or is it still a draft?**

It is past the draft stage. SEP-2243, titled "HTTP Header Standardization for Streamable HTTP Transport", is a Standards Track proposal for the Model Context Protocol (MCP). The MCP Transports Working Group created it on 2026-02-04, and its status is Final.

Final does not mean it tracks the protocol as it stands today. The SEP is preserved as a historical record of the design as it was accepted, and protocol changes made after finalization are not folded back into it. For binding requirements, work from the current MCP specification and its changelog, and use SEP-2243 to understand the original design and the reasoning behind it.